A school timetable builder counts on the API to keep replies and tool arguments in an exact shape, so its code parses them without checking. Before it moves to Claude Fable 5.2, that feature, structured outputs, needs two checks.

The first is size. Claude Fable 5.2's schema complexity limits are lower than Claude Opus 5.6's. It allows 20 strict tools where Claude Opus 5.6 allows 256, for example, and a request over a limit returns a 400 error. The developer compares each request against the lower limits.

The second is the organization's key setup. With customer-managed encryption keys (CMEK), Claude Opus 5.5 supports structured outputs and Claude Fable 5.2 doesn't. If the builder runs in a CMEK organization, the developer removes `strict: true` and `output_config.format` from the migrated requests and writes validation code that inspects each timetable before it is used.